**Q: How does the Claude API represent whether an organization webhook endpoint is on or off? What values should my code expect?**

The Claude API's beta organization Webhooks API defines a type for this, `BetaOrganizationWebhookEndpointState`. It indicates whether deliveries are sent to an organization webhook endpoint, and it has exactly two possible values:

```
BetaOrganizationWebhookEndpointState = "disabled" or "enabled"
```

Both values are lowercase strings rather than booleans, so code that checks the state should compare against `"enabled"` and `"disabled"`. The type belongs to the beta API that manages an organization's webhook endpoints under `/v1/organizations/webhooks`.